When the person or team handling access, seat, and feature questions for a Claude Team or Enterprise organization moves to a new address or goes by a new name, members need updated details. A Primary Owner or Owner handles this by editing the existing fields and saving once more, all within the Internal help contact section.